`image` and `audio` are two content types that an MCP (Model Context Protocol) tool can return, as listed in the tool-design reference of the `build-mcp-server` skill (`mcp-server-dev` plugin, anthropics/claude-plugins-official). Both carry base64 `data` together with a `mimeType`. The `image` type is meant for screenshots, charts and diagrams, while `audio` is meant for TTS (text-to-speech) output and recordings.

```
{ type: "image", data: base64, mimeType }
{ type: "audio", data: base64, mimeType }
```